An eight-month comparison passed off as multi-year is worse than having none, according to Anthropic's Claude for Financial Advisors plugin. The risk arises because the platform's comparison tool, without notice, shrinks to the period for which both the current and proposed portfolios have history, and a recently added holding can shorten that period. Claude's instructions are to disclose a short window and its length, report the platform's figures as returned with no recomputation, and name the advisory fee applied. They appear in Step 4b of the portfolio-rebalance-review skill.